The fourth decision rule in a measured latency search of a Claude API workload names the test that says whether two configurations (combinations of model, effort and thinking) differ in seconds. It also holds two settings for the quick first pass: the subset of eval tasks that pass runs on, and the margin under the quality bar at which a configuration is dropped. An example margin is the quality noise plus a few points.